**Briefing for integrators: new data exposed by Claude Code 2.1.41 to 2.1.47**

Teams that build scripts, hooks or SDK applications around Claude Code, Anthropic's agentic coding tool, gained four new points of access to session data in these releases.

**Rate limits through the SDK.** Version 2.1.45 added two types, `SDKRateLimitInfo` and `SDKRateLimitEvent`. They let SDK consumers receive rate limit status updates, which include utilization, reset times and overage information.

**Final responses through hooks.** As of 2.1.47, Stop and SubagentStop hook inputs contain `last_assistant_message`. Its value is the final assistant response text, so a hook can get that text without parsing transcript files.

**Added directories through the statusline.** Also in 2.1.47, the statusline JSON gained `added_dirs` inside its `workspace` section. External scripts can use it to see which directories were added via `/add-dir`.

**Fast mode through telemetry.** Fast mode became available for Opus 4.6 in version 2.1.36. Version 2.1.41 followed with a `speed` attribute on OTel events and trace spans, added for fast mode visibility.

Two configuration changes from the same releases are relevant to anyone maintaining a shared setup. Version 2.1.45 began reading `enabledPlugins` and `extraKnownMarketplaces` from directories passed with `--add-dir`. Version 2.1.47 added the `chat:newline` keybinding action, which makes multi-line input configurable.